Programme notes for a film festival are generated over a chain of requests to `claude-fable-5-1`, and the app logs each one. The latest response left the turn unfinished with no usable token, but the log still holds the second request in full.

That logged request is a way back in. Under Resumable Messages (beta, header `resumption-2026-10-08`), a resuming request carries a resumption token along with the turn's blocks. An earlier resuming request can be sent again exactly with its own token and its own blocks. Every response that came after it gets discarded.

Two limits apply. The retry works only until that earlier token expires, so an old log entry may be useless. Server tools can also run again, so any tool work from the discarded responses may be repeated.